An IT administrator at a large manufacturer has one code-review plugin and three audiences. Engineers should get it without lifting a finger, the legal team may want it occasionally, and everyone else would only find it clutter. His workaround so far has been to list it for all staff and tell most of them to ignore it.

Group-level plugin access fits this case, and it is available on Claude Enterprise plans. It lets admins override a plugin's organization-wide installation preference for specific groups. He can auto-install the plugin for the Engineering group, make it available for Legal to install on their own, and hide it from everyone else. The controls are on the Organization settings > Plugins & skills page, and setting them requires an Owner or a custom role that includes managing the organization's libraries.